Does automating replies have to make service feel worse? Tomás, who manages customer experience for a chain of gyms, hears that question from his own staff whenever the subject comes up, and he wants to hear from someone who has done it.

One answer comes from Fergal Reid, a VP of AI quoted on Anthropic's customer support solutions page. Reid said: "With Claude, we're not just automating customer service—we're elevating it to truly human quality." He went on to describe the effect on staff: "This lets support teams think more strategically about customer experience and what makes interactions genuinely valuable." Tomás can bring both halves to his team, one about the quality of automated service and one about where people's attention goes. It is Reid's view of his own company's work with Claude, published by Anthropic as a testimonial.